Two 400 errors can follow an upgrade from Claude Mythos 5.1 to Claude Mythos 5.2 if tool definitions are left as they were. One comes from the advisor tool (beta): when Claude Mythos 5.2 is the executor, an advisor on Claude Mythos 5.1 or Claude Fable 5.1 is rejected, and the advisor's `model` must be `claude-mythos-5-2` or `claude-fable-5-2`. The other comes from computer use through `computer_20251124`, which works with Claude Mythos 5.2 only on Amazon Bedrock. On other platforms, update the agent loop and declare `computer_toolset_20260801`.